AI-accelerated offense has compressed the timelines on which attackers exploit systems, according to Anthropic. Because of that compression, controls that provide only friction are no longer counted as sufficient even at the lowest of Anthropic's three capability tiers for agent security. That lowest tier, whose floor has been raised, is called Foundation and is defined in the guide "Zero Trust for AI Agents."